In a language-learning app, lessons run on Claude Sonnet 5.6, but quick vocabulary drills in the same conversation go to Claude Sonnet 5.5. The developer plans to delete the lesson model's reasoning from the stored chat at each switch, figuring that the drill model can't use it.

She's right that it can't, but the deletion is unnecessary and costly. Thinking blocks, which hold Claude Sonnet 5.6's reasoning, carry over only to Claude Opus 5.6. For a request to any other model, the Claude API drops them from that request by itself.

The app should store the whole conversation and keep sending the full history, thinking blocks included. When the lesson resumes on Claude Sonnet 5.6, the model can read its own earlier blocks again, which wouldn't be possible had the app erased them.